`refresh.status` gives the outcome of the refresh attempt in a result from the Claude API's beta `mcp_oauth_validate` endpoint, which validates a vault's MCP OAuth credential. It takes one of four values:

- `"succeeded"`: the token endpoint returned a new access token.
- `"failed"`: the token endpoint returned an error response, detailed in `refresh.http_response`.
- `"connect_error"`: the token endpoint could not be reached because of a DNS, TLS or connection error.
- `"no_refresh_token"`: no refresh token is stored for the credential, so no exchange was attempted.